# Forum thread: my portfolio-coaching app feels different on Claude Opus 4.8

**Question.** My app helps illustrators present their work. It writes long feedback on each project, then drafts a portfolio page and a slide deck. After switching to Claude Opus 4.8 I see three things. The feedback opens with a verdict and barely uses emoji. My rule about bolding project titles was applied to the first project only. The deck also looks much like the web page. Are these bugs?

**Accepted answer.** All three match how Claude Opus 4.8 behaves by default.

*Feedback tone.* Prose style in long-form writing might shift whenever you adopt a new model. The Claude Opus 4.8 baseline is direct and opinionated. It uses emoji sparingly and keeps validation-forward phrasing, the kind that leads by affirming the reader, to a minimum. Your product relies on a particular voice, so test your style prompt again against that baseline. For a warmer, more conversational voice, Anthropic offers this example:

```text
Use a warm, collaborative tone. Acknowledge the user's framing before answering.
```

*Bold titles.* Claude Opus 4.8 takes prompts literally and will not quietly extend an instruction from the item it was given for to the others. The effect is most marked at lower levels of the effort parameter, so check which level you run. The fix is to write the scope into the prompt. The model sentence is "Apply this formatting to every section, not just the first one"; in your case, say that the rule covers every project.

*Matching deck and page.* Claude Opus 4.8 has a default house style for visual design, and it shows up in slide decks as well as in web UIs. Portfolio briefs are among those it suits, along with editorial and hospitality ones, so you may have nothing to fix there.